**Hi! We use Claude through the Anthropic-managed setup on Google Cloud, and I can't work out where my project and workspace IDs belong when listing models. Headers?**

They belong in the URL path. For Google Cloud (Anthropic managed), the List Models request goes to `claude.googleapis.com`, with the project after `projects/`, the location `global`, and the workspace after `workspaces/`, followed by `/invoke/v1/models`:

```bash
curl https://claude.googleapis.com/v1/projects/$ANTHROPIC_GOOGLE_CLOUD_PROJECT/locations/global/workspaces/$ANTHROPIC_GOOGLE_CLOUD_WORKSPACE_ID/invoke/v1/models \
    -H 'anthropic-version: 2026-10-21' \
    -H "Authorization: Bearer $(gcloud auth application-default print-access-token)"
```

For authentication, the bearer token is a gcloud access token, printed by `gcloud auth application-default print-access-token` and substituted into the `Authorization` header. The only other header in the command is `anthropic-version`.